**Testing a prompt on many messages**

Reading a handful of Claude's replies shows how a prompt handles only that handful of messages. A prompt on Claude Platform, such as one that uses examples to set format and tone, can be tested far more widely by setting goals for the replies and measuring Claude's output against them across many messages. A test of this kind is called an eval, and it's taught in the Claude Academy course Introduction to evals.